**Keeping a team on the same models after a Claude Code update**

A Claude Code update can move a whole team to a newer model at the same time unless the model IDs are pinned. Teams on Claude Models on Google Cloud (Anthropic managed) avoid this by choosing Claude API model IDs and placing them in the same `env` block as the variables that connect Claude Code to the provider. Opus, Sonnet, Fable and Haiku each have a variable, shown here with example values:

```json
{
  "env": {
    "ANTHROPIC_DEFAULT_OPUS_MODEL": "claude-opus-5-5",
    "ANTHROPIC_DEFAULT_SONNET_MODEL": "claude-sonnet-5-5",
    "ANTHROPIC_DEFAULT_FABLE_MODEL": "claude-fable-5-1",
    "ANTHROPIC_DEFAULT_HAIKU_MODEL": "claude-haiku-4-5-20251001"
  }
}
```